**Name, model, prompt and tools in one YAML block**

To define a whole agent in one place, with its name, model, multiline system prompt and tool list, put them in a YAML heredoc (inline text fed to stdin) for the `ant` CLI. Agents are in beta on the Claude API, so the command lives under the `beta:` prefix.

```bash
ant beta:agents create <<'YAML'
name: Research Agent
model: claude-opus-5-6
system: |
  You are a research assistant. Cite sources for every claim.
tools:
  - type: agent_toolset_20260401
YAML
```

No flags are needed, because `ant` sends every field that the document contains.